A Cloud Functions job drafts replies to hotel guest reviews using the Claude API. Its developer wants exactly one Google service account, the one attached to that function, to be allowed in, and she has to decide how to identify it to Anthropic.

Workload Identity Federation handles this through a federation rule, whose `match` block lists what a Google-signed identity token must contain before it is exchanged for a Claude API access token. She should match the subject exactly, placing the account's full numeric unique ID in `claims.sub`:

```json
"match": {
  "audience": "https://api.anthropic.com",
  "claims": {
    "sub": "104892101234567890123",
    "email": "inference-worker@my-project.iam.gserviceaccount.com"
  }
}
```

For Google tokens, `subject_prefix` should never be used. The ID has no stable prefix, and a trailing `*` would match unrelated service accounts in any Google Cloud project. `gcloud iam service-accounts describe` with `--format='value(uniqueId)'` prints the ID.